Two calls to `get_weather` in the same Claude API turn share a tool name, yet the San Francisco forecast and the New York forecast each have to be matched to the right request. Every `tool_use` block from Claude has an `id`, and the application repeats it in the `tool_result` it sends back, under the key `tool_use_id`. In Python, for each `tool_use` block and its output `result`:

```python
tool_results.append(
    {"type": "tool_result", "tool_use_id": tool_use.id, "content": result}
)
```